Fatima's overnight job collects her university lab's Claude usage figures. When it fails, the log shows only a generic stack trace, and she can't tell whether to fix the credential or simply run it again.

The Claude Cookbook's Python wrapper for the Usage & Cost Admin API separates those cases. It sets a 30-second request timeout. It treats HTTP 401 as an invalid API key or insufficient permissions, and HTTP 429 as an exceeded rate limit to be retried later. With `url`, `headers` and `params` already defined:

```python
import requests

try:
    response = requests.get(url, headers=headers, params=params, timeout=30)
    response.raise_for_status()
except requests.exceptions.HTTPError as e:
    if response.status_code == 401:
        raise ValueError("Invalid API key or insufficient permissions") from e
    elif response.status_code == 429:
        raise requests.exceptions.RequestException(
            "Rate limit exceeded - try again later"
        ) from e
    else:
        raise requests.exceptions.RequestException(f"API error: {e}") from e
```

After a 401 Fatima checks her Admin API key, and after a 429 she waits.